A developer of a student grading platform has Claude run a submission's tests in the background. The tests have just finished, and two things are outstanding: the original slow call and Claude's request to pause. He is unsure whether to send one message or two.

With async tools on the Claude Messages API, supported by Claude Opus 4.8 and newer, the slow call was first answered with `status: "running"`, and Claude then called the `wait` tool. One `user` message now carries both `tool_result` blocks, the `wait` result first and the outcome second:

```json
{ "role": "user", "content": [
  { "type": "tool_result", "tool_use_id": "toolu_02", "content": "A result arrived." },
  { "type": "tool_result", "tool_use_id": "toolu_01", "content": "227 passed, 1 failed: test_login" }
] }
```

Here `toolu_02` is the `wait` call and `toolu_01` is the test run. The second block has no running status, so it ends that call.